**Q: Must users start fresh threads when we upgrade to Claude Fable 5.2? I assumed old ones can't carry over.**

They can carry over. A conversation begun on Claude Fable 5.1 or Claude Opus 5.5 can be continued on Claude Fable 5.2.

The exception concerns threads your code edited along the way. Claude Fable 5.2 runs a prefix check on each request, and it fails when `system`, `tools` or earlier messages were changed mid-conversation and thinking blocks are sent back. A thread in which you swapped the system prompt, altered the tool definitions or rewrote an earlier turn can therefore receive a 400 error saying a thinking block "is bound to a different conversation." Retrying the identical request body doesn't clear that error.